**When a project's uploads near the context window limit**

Adding many documents to a Claude project can bring its knowledge base close to the context window limit. For users on a paid plan, Claude responds by expanding the project's capacity on its own. The mechanism it enables is called RAG (retrieval augmented generation) mode. The trigger is the amount of project knowledge, and the condition is having a paid Claude plan.